Writing a zoom helper from scratch was not going well for a developer whose marketing dashboard app answers questions about screenshots full of small charts. He wanted Claude Fable 5.1 to be able to pick part of a screenshot and see it larger, and he kept second-guessing how to describe such a tool to the model.

Anthropic publishes a working definition in the Claude cookbook's crop tool recipe: https://platform.claude.com/cookbook/multimodal-crop-tool. An image-cropping tool returns a chosen region of an image, cropped and enlarged, so Claude Fable 5.1 can examine specific details in more depth. It suits cases where running a container is too much overhead. For the full benefit on dense charts, the model runs as an agent with a container holding the raw images and libraries such as PIL and OpenCV.